Before recommending a connection between Claude and his company's planning platform, a data engineer named Kwame wants to know how many operations it exposes and which of them deal with finding and querying data.

The Abacum plugin's page in the Claude marketplace lists 24 tools, and every name begins with the prefix `abacum_`. The ones that concern data and queries include these seven:

```
abacum_describe_data
abacum_execute_sql
abacum_search
abacum_list_tables
abacum_unload_tables
abacum_get_datasets
abacum_describe_dataset
```

Kwame can see from the names that the set covers SQL execution, search, tables and datasets. The other tools among the 24 have names referring to models, scenarios, variables, variance analysis, spaces, input tables, version edits and skills.